**Q: I set `chatCodeExecutionEnabled` in our managed config for Claude Desktop so Claude could analyze spreadsheets. Is that still the right key?**

No, the name is out of date. Claude Desktop v1.14271.0 (2026-06-18) made a breaking change for third-party (3P) deployments and renamed that managed configuration key to `chatAdvancedFileAnalysisEnabled`. The old name, `chatCodeExecutionEnabled`, had been added only two days earlier in v1.13576.0 (2026-06-16). Any managed configuration that set the old key had to be updated to the new one.

The purpose did not change with the rename. The key lets Claude analyze attached files, such as spreadsheets and presentations, by running code in a sandbox that is scoped to the session's attachments. It also remained off by default, so an administrator has to turn it on under the new name.